An entry point serves as the working definition of "the app" in an eval of a Claude feature. It is the function, endpoint or script that accepts a user input and produces the output that matters. Reading enough of its code shows which model is used, which provider is called, what the system prompt says, which tools are available and what the output looks like. The eval has to work with all of those.